An application that tracks a Claude Managed Agents session without polling or holding an SSE stream can subscribe a webhook endpoint to the event types it needs. To hear each time the agent enters `running`, not only the first time, subscribe to `session.status_run_started`. An automatic retry after a transient error is announced by `session.status_rescheduled`. A renamed or reconfigured session produces `session.updated`. Each completed iteration of the outcome grader arrives as `session.outcome_evaluation_ended`. The handler finds these values in the payload's `data.type` field and then fetches the session for its current state.